Junior developer Emeka has just installed a security scanner in Claude Code and can't remember what it offers or how to start it. His mentor, who already knows what she wants, would rather skip menus.

The Claude Security plugin serves both of them. At the Claude Code prompt, `/claude-security` opens a menu of jobs, such as **Scan codebase**, scanning a set of changes, and **Suggest patches**. Emeka can browse that menu and pick one.

His mentor can name the job directly, as arguments to the command:

```text
/claude-security scan my branch
```

That request scans only her branch's changes and needs Git. Plain language is a third option. Either of them can type a request such as "scan the whole repo with the Claude Security plugin" at the Claude Code prompt, without a slash command.